# Troubleshooting: a Claude Code feature is missing after gateway sign-in

This entry applies to Claude Code sessions connected through the Claude apps gateway, the self-hosted service that routes inference to an organization's model provider (the upstream) after single sign-on. Each symptom below is a known limitation of gateway sessions.

**Symptom: Claude has no WebSearch tool.**
Server-side web search is not available. From the CLI's position, the upstream provider that the gateway routes to is invisible, so the CLI can't verify that web search is supported and disables WebSearch.

**Symptom: Remote Control shows an error that names the gateway.**
That error is the expected behavior. Remote Control is not available when the session goes through the gateway.

**Symptom: `/design-sync` doesn't work.**
The command needs claude.ai, and the CLI doesn't contact claude.ai on gateway sessions.

**Symptom: `/import` or `claude import` is unavailable.**
Both belong to the group of features that need feature-flag fetching. The CLI skips the flag fetch on gateway sessions, which turns those features off.

**Symptom: global cache scope or token-efficient tools aren't in effect, and the operator suspects a stripped beta header.**
The gateway isn't filtering anything here. It hands the `anthropic-beta` values that the CLI sends to every upstream, and operators keep no beta allowlist that could be missing an entry. These two are first-party-only optimizations, and the CLI doesn't enable that class of optimization on gateway sessions.

In all five cases the cause lies in how the Claude Code CLI behaves on a gateway session: it disables the feature, skips the fetch, or doesn't contact the service that the feature needs.